The PlanetScale connector for Claude splits query execution across two tools, one for read queries and another for write queries:

```
planetscale_execute_read_query
planetscale_execute_write_query
```

Because a write tool appears in the list, the connector's tool set is not limited to reading. The connector itself is listed in the Claude marketplace as giving authenticated access to a user's Postgres and MySQL databases.